The Next Steps list in the Zoom plugin's "AI-Powered Team Chat Bot with LLM Integration" use case, in the anthropics/knowledge-work-plugins GitHub repository, recommends a six-step build order. A developer first builds the basic chatbot, second adds LLM integration, and third implements intent parsing, which reads the LLM's response to decide what the user wants. The fourth step adds REST API calls for meetings, the fifth tests the end-to-end flow, and the sixth deploys to production.